# Decision Guide: Cadence, Horizon and Mix for a Small Business Content Calendar

The social-content-engine skill in Anthropic's Small Business plugin gives Claude guidance on three planning choices for an owner's content calendar.

## How often should the business post?

At a rate the owner can actually sustain, held steady. The skill argues that three good posts a week beat fourteen mediocre ones followed by a three-month silence, and says almost every owner arrives with that second pattern. Its starting points depend on staffing:

| Who handles the business | Workable starting cadence |
|---|---|
| Solo owner, no marketing help | 2 posts a week, 1 email a month |
| Owner plus an office manager | 3–4 posts a week, 1 email every two weeks |
| Someone is on marketing | 5 posts a week, weekly email |

## How far ahead should it plan?

The horizon, meaning the stretch of future dates the calendar covers, defaults to 30 days. A 60- or 90-day horizon is used only when the owner has a reason with a date attached, such as a seasonal push, a launch or a trade show.

## What kinds of posts fill the slots?

The skill holds that a calendar made entirely of promotion stops working, so it aims for a rough split:

- **40% useful:** the post teaches something.
- **30% proof:** real work and real customers.
- **20% offer:** the actual ask.
- **10% people:** who the owner is.

If a category is short on material, look at proof. The skill says owners underuse those posts even though they are the ones that perform, and it has Claude ask for job photos.